The Files API is an example of an Anthropic API service with longer retention under the customer's control. Anthropic's standard practice for API users is to delete inputs and outputs from its backend automatically within 30 days of receipt or generation. Using a service such as the Files API is one of the exceptions to that practice, so a customer should not assume that the 30-day automatic deletion applies to it.